`group_by[]=workspace_id` makes `/v1/organizations/cost_report` attribute a Claude Console organization's costs to its workspaces, which is the basis for chargebacks. Adding `group_by[]=description` to the same request gives more detail. In this legacy Usage and Cost API, usage and costs that belong to the default workspace have `null` as their `workspace_id`.

```bash
curl "https://api.anthropic.com/v1/organizations/cost_report?\
starting_at=2025-01-01T00:00:00Z&\
ending_at=2025-01-31T00:00:00Z&\
group_by[]=workspace_id&\
group_by[]=description" \
  -H "anthropic-version: 2026-10-21" \
  -H "x-api-key: $ANTHROPIC_ADMIN_KEY"
```